**Troubleshooting recipe cards made with Claude**

**The original card is faded and full of shorthand.**
Upload a photo or file of it anyway. Claude can read handwriting, interpret abbreviations and understand how a recipe is structured even from faded or damaged cards. If the quantities are imprecise, ask Claude to convert the vague measurements into exact amounts and to rewrite the method as clear steps.

**Some ingredients or steps are missing altogether.**
Enable Web Search and tell Claude explicitly that you want it to search online. For example:

> The ingredient list is water-damaged. Search the web for traditional recipes and intelligently fill gaps based on what's visible and authentic preparation methods.

**There is no Web Search switch to turn on.**
The new Claude experience has no web search toggle. In that version, Claude searches the web when it helps.

**The finished card looks generic.**
Claude can opt for generic designs by default, so guide it toward your quality bar. Three approaches are worth trying:

- Name the standard you are aiming for: "make this look like work from a top design agency."
- Frame the task through an expert's perspective: "approach this as an experienced designer would."
- Ask Claude to grade its output against quality criteria.

**The second attempt still feels basic.**
Reaching the design you prefer can take iteration. Pinpoint what is missing from the current version and ask for targeted improvements to those parts.